One `resources` entry per repo is the rule for multi-repository sessions in Claude Managed Agents (beta). Every entry carries the required `type`, `url` and `authorization_token`. Two repos in TypeScript, inside `client.beta.sessions.create`:

```ts
resources: [
  {
    type: 'github_repository',
    url: 'https://github.com/owner/frontend',
    authorization_token: process.env.GITHUB_TOKEN,
  },
  {
    type: 'github_repository',
    url: 'https://github.com/owner/backend',
    authorization_token: process.env.GITHUB_TOKEN,
  },
],
```